**Where does a Claude Tag channel get its credentials from? We've connected tools all over our org. Can Claude in any Slack channel use all of them?**

No. In Claude Tag, each Slack thread runs as a session in its own sandbox, and a channel session can use only access that an admin applied in one of four places: the channel itself, the channel's workspace, all of Slack (the **Slack** page), or a channel rule, which is a bundle of access an Owner applies to a channel name pattern. Access applied anywhere else in your organization is invisible to the session. No request from the session's sandbox can carry a credential that doesn't apply to its channel.